A tutoring app might want students to watch an outline of Claude's reasoning appear on screen before the solution does. The Claude API supports that order of display: a summary of the thinking can be shown piece by piece as it comes in, followed by the answer. This is done by streaming thinking summaries, which belong to the thinking blocks of a response. In a tool loop, a request that only processes tool results can skip thinking at any effort level, including `xhigh` and `max`, leaving no summary for that step.